A market researcher asks why her team's Claude agent will not open a link that turned up in its own search results. Her engineer looks up the agent with `anthropic_beta_agents`, the data source that lists Claude Managed Agents in the Anthropic Terraform provider (public beta). He reads this read-only block:

```
items.tools.agent_toolset_20260401.configs.web_fetch.url_sources.server_tool_results
```

The block says which of the `web_search` and `web_fetch` tools' results contribute URLs that may be fetched. It has four nested variants: `all`, `except`, `none` and `only`. The `all` and `none` variants carry no attributes of their own. The other two each hold a `tools` list: in `except` it names the tools whose results do not contribute, and in `only` it names those whose results do. When the block is null, it was not set, which allows both tools' results.